The Craft plugin, as its Claude Marketplace listing describes it, gives Claude a persistent workspace. The listing names four uses for that workspace: saving research, drafting content, tracking to-dos and organizing everything into folders. The stated aim, in the listing's own words, is "so your best thinking lives beyond the conversation."